**Worked example: diagnosing a disappointing contract review**

A knowledge worker gives a large language model a long contract and asks for a review. The reply overlooks a clause and makes a doubtful claim about a recent development. Sending the same request again would be a generic retry. Claude Academy's course "AI capabilities and limitations" offers a three-step diagnostic for any unexpected output instead.

**Step 1: name the property in play.** The course's four properties are Next Token Prediction, Knowledge, Working Memory and Steerability, and in real tasks they collide. A long contract review is one of its own illustrations: the task strains working memory while reaching past what the model knows. Here the missed clause points to Working Memory and the doubtful claim to Knowledge.

**Step 2: place the task on the spectrum.** Each property runs from capability to limitation. A lengthy document and a recent subject push this task toward the limitation end on both counts.

**Step 3: apply a targeted fix.** For working memory, meaning the context window, the worker sizes the contract against the window before restarting. The available placement strategies are front-loading, chunking and re-supplying critical information, so the worker puts priorities first, splits the contract and restates key details along the way. For knowledge, the knowledge cutoff and uneven training coverage limit what the model has, so the worker considers whether web search, retrieval or tool use would close the gap.

A vague creative brief would produce a different collision, testing steerability just where next-token prediction wants to fill in something plausible. Locating tasks on each continuum in this way is how the course practices calibrated trust.